The field-ordering rule for Claude Models on Google Cloud (Google managed) applies when an application uses prompt caching together with Resumable Messages, the beta feature that continues a stopped turn with a token. Under this rule, each request body places `messages` earlier than the top-level `resumption` field. It holds for every request, not only for the one that resumes. Applications written with the Python, Go, Java, or PHP SDK follow a different instruction: they leave field order alone and send an unchanged `max_tokens` value from the start of the turn to its end.